Claude identity verification data stays between three parties: the user, Anthropic, and Anthropic's fraud prevention partners. There is one exception, which is when Anthropic is legally required to respond to valid legal processes. The data is never shared with third parties for marketing, advertising, or any purpose unrelated to verification and compliance.